An explicit self-verification instruction belongs in prompts for long-running Claude Fable 5 tasks. It names three things: how often to check, who does the checking (subagents), and what the work is measured against (the specification). Replace the bracketed placeholders with the interval you want. Subagents are specified because separate verifiers with a fresh context tend to outperform self-critique.

```text
Establish a method for checking your own work at an interval of [X] as you build. Run this every [X interval], verifying your work with subagents against the specification.
```